An Owner of a real estate firm's Claude organization has just moved three brand kits over from claude.ai/design. She wants to find them in Claude and make the main one the firm's standard choice.

Design systems moved from standalone Claude Design appear in the design system menu whenever someone makes designs and slide decks in Claude. To see all of them in one place, she opens the Artifacts page (called Library for some accounts), opens the Claude Design menu, and chooses "View design systems." Clicking a design system's name opens it.

That same list is where Owners set the organization's default design system. She opens the main kit's menu and chooses "Set as default." On Team and Enterprise plans, having a default helps people get the most out of artifacts.